Failing a platform's own test doesn't end the evaluation of an end customer for Enterprise Frontier Safeguards (EFS), since the platform then looks at Anthropic's eligibility list as well. Passing lets the platform skip the list and mark the customer as eligible, but only when the customer also holds a direct agreement with the platform. In either case, the date, the result, and the criteria used go on record. This sequence belongs to platforms whose eligibility criteria Anthropic approved in writing, and those criteria are always applied before the list.